**Code review: porting a Get a Dream call from Google Cloud to Claude Platform on AWS**

A team retrieves dreams, the memory-store reorganization jobs of the Claude Dreams API (research preview, with shapes that may change without a stable endpoint's deprecation period). Their existing script targets Google Cloud (Anthropic managed):

```bash
curl https://claude.googleapis.com/v1/projects/$ANTHROPIC_GOOGLE_CLOUD_PROJECT/locations/global/workspaces/$ANTHROPIC_GOOGLE_CLOUD_WORKSPACE_ID/invoke/v1/dreams/$DREAM_ID \
    -H 'anthropic-version: 2026-10-21' \
    -H 'anthropic-beta: dreaming-2026-04-21' \
    -H "Authorization: Bearer $(gcloud auth application-default print-access-token)"
```

The pull request swaps only the URL for the AWS one and keeps every header.

**Comment 1: authentication.** The bearer token printed by `gcloud auth application-default print-access-token` belongs to the Google Cloud request. For Claude Platform on AWS, use curl's `--aws-sigv4` and `--user` options, and pass the session token in `x-amz-security-token`.

**Comment 2: workspace.** On Google Cloud the workspace ID is a segment of the path. The AWS URL has no such segment, so the AWS request carries it in the `anthropic-workspace-id` header.

**Comment 3: keep these.** The `anthropic-version` and `anthropic-beta` values are identical on both platforms, and `$DREAM_ID` still holds a string of the form `drm_...`.

The revised version:

```bash
curl https://aws-external-anthropic.$AWS_REGION.api.aws/v1/dreams/$DREAM_ID \
    -H 'anthropic-version: 2026-10-21' \
    -H 'anthropic-beta: dreaming-2026-04-21' \
    --aws-sigv4 "aws:amz:$AWS_REGION:aws-external-anthropic" \
    --user "$AWS_ACCESS_KEY_ID:$AWS_SECRET_ACCESS_KEY" \
    -H "x-amz-security-token: $AWS_SESSION_TOKEN" \
    -H "anthropic-workspace-id: $ANTHROPIC_AWS_WORKSPACE_ID"
```

**Comment 4: region.** `$AWS_REGION` appears twice, once in the hostname and once in the signing string `aws:amz:$AWS_REGION:aws-external-anthropic`.